**Checking what you learned about the Claude API**

Learners who want to test their knowledge while studying the Claude API get seven module quizzes and one Final Assessment, 8 quizzes in all, in a course that also carries a completion badge. The earliest check has a listed length of 6 minutes and closes the module about API access. Its name is "Quiz on accessing Claude with the API", and it is the first quiz of "Building with the Claude API" on Claude Academy.